Say an engineering channel in Slack needs Claude to reach the team's tools. The access is grouped under a name, and that named set is then attached to the channel; a Slack workspace is the other possible attachment target. The named set is called a Claude Tag Bundle, and a script can attach it with the Claude Tag API, the beta through which Claude Enterprise organizations control what Claude can access in Slack.